**Env var names for the risk detection settings?**

*Self-hosted Claude Managed Agents. Just need the mapping.*

Three settings, each with a matching variable:

| Settings key | Environment variable | Controls |
| --- | --- | --- |
| `risk_detection.serve` | `CMA_RISK_DETECTION__SERVE` | Whether the server offers risk detection |
| `risk_detection.retention_age` | `CMA_RISK_DETECTION__RETENTION_AGE` | How long reviews and past checks are kept |
| `console.timezone` | `CMA_CONSOLE__TIMEZONE` | Time zone of the daily check and of email times |

Note the double underscore where the key has a dot. Check your deployment type before exporting any of them: on Docker Compose and Kubernetes, these belong in the server's settings file instead of in variables. Apply the change after editing. A retention value starts deletion that can't be undone.